A knitting-pattern marketplace validates every bulk job against a checklist of published maximums before asking its agent to begin. A job passes the checklist and fails anyway.

Claude Managed Agents enforces further limits on workflows that aren't listed with the published ones. A workflow, part of the beta dynamic workflows feature, is a program an agent writes to run many agents, and a workflow run is its execution. The symptom depends on timing. If the workflow is over an unlisted limit when the agent starts the run, the server refuses the start: the client gets a `workflow_run.error` event and no run. If the run goes over one later, a `workflow_run.error` arrives and the run can then end with `unknown_error`.

The marketplace's client should handle `workflow_run.error` in both situations and not assume that a run exists behind each one.